Someone on the sales team says that a Claude project they used last month has disappeared, and the help desk technician, Amara, wants to know whether a person removed it and when.

She can check with the Claude Compliance API by calling "Get project details", `GET /v1/compliance/apps/projects/{project_id}`, and reading `deleted_at`. If an end user deleted the project, this field holds the date-time of that deletion, in a form like `"2019-12-27T18:11:19.117Z"`. Otherwise it is null.

There is an exception to check first. The boolean `is_coordinated` is true for projects whose conversations are remote sessions, and for those projects `deleted_at` is always null. Amara can use `deleted_at` to answer her question only when `is_coordinated` is false, that is, for projects made up of chats.